**Style guide for the text fields of a multiagent team**

A Claude Managed Agents (beta) team is steered largely by prose. A coordinator agent delegates to subagents from its roster, and four kinds of text decide how well that goes. Each has a different reader.

**`name`, read by the coordinator.** Choose a label that signals the role, such as "Chart builder". Two agents on the same roster cannot share a name. Never use `self` as a name. The roster's `{"type": "self"}` entry is presented to the coordinator under the coordinator's own name, so that name also acts as a roster label when copies are allowed.

**`description`, read by the coordinator.** Together with the name, it is what the coordinator uses to choose whom to spawn. State what the agent is good at and what to hand it.

- Weak: "Handles visuals."
- Strong: "Builds charts from CSV files. Give it the file path, the columns to plot and the output path."

**The coordinator's `system` prompt, read by the coordinator.** Delegation policy lives here. Cover what to hand off and to which agent, how many to run at once, what the coordinator keeps for itself, and what is too small to be worth delegating.

- Weak: "Use your team when helpful."
- Strong: "Send each dataset to Chart builder, three at a time. Write the commentary yourself. Rename files yourself."

**The delegated task, read by the subagent.** The coordinator's conversation is invisible to the subagent, so "chart the file we discussed" refers to nothing. A usable task contains the paths, the constraints and the report format: "Plot monthly revenue from the CSV at this path, exclude incomplete months, save under `/mnt/session/outputs/`, and reply with the file path plus one sentence on the trend."